On Claude Opus 5.6 and Claude Sonnet 5.6, the default prompt for threshold compaction (the beta `compact_20260112` edit in the Claude Messages API, header `compact-2026-01-12`, which summarizes older context) gives three confidentiality directions:

1. Leave out values that the system prompt or system messages say not to reveal.
2. Keep the rule that protects each value.
3. Allow the summary to include what the user shared.

These directions are not a guarantee. A summary can still contain confidential values, so applications should not show it to end users.